Monthly payroll totals are enough for a month-end close, so per-person detail stays out of the packet even though the payroll connector, Gusto or QuickBooks Payroll, returns it. The excluded items are home addresses, deductions, hours, rates, employee names and any amount tied to one person. This exclusion is written into month-end-prep, the closing skill of Anthropic's Small Business plugin.